Opening or following up on a GitHub pull request from Claude Code depends on a command-line tool that is both installed and signed in. When one of those is missing, `/ship` (which opens a pull request) or `/steward` (which follows up on one that's already open) prints a message that ends in `isn't installed` or `isn't signed in`. The tool that both messages name is the GitHub CLI, `gh`. The fix has three steps: install it, run `gh auth login` in your shell, and run `/ship` or `/steward` once more.